# Slow first turn after a short break in Claude Code

When you step away from Claude Code for more than five minutes and the next response is slower, the cached prefix may have expired and been recomputed. This is expected under default settings if you authenticate with an API key, run through a cloud provider, or are drawing on usage credits beyond your plan's limit. Under those three kinds of billing, every request, inside the main conversation or outside it, defaults to the five-minute prompt cache time to live (TTL).